Switching off Claude Tag read-only mode is the required first step for some changes, and an organization owner must do it. These are changes that the mode refuses in claude.ai and Slack and that the Claude Tag API (beta, Claude Enterprise organizations only) doesn't offer whether the mode is on or off. Examples include a refused setting change on the Slack defaults, disconnecting a workspace or Enterprise Grid, and attaching a Bundle to a group direct message.